**Q: I track to-dos inside my Evernote notes. I believe the Claude plugin handles those too, including ones that were assigned to me. Can you confirm?**

Yes, task management is covered. According to the Evernote plugin's listing in the Claude marketplace, the Evernote MCP server, which connects an Evernote account to AI tools, manages tasks inside your notes. It can create tasks, update their status and change their due dates. It can also find the tasks that you own or that have been assigned to you, and it can filter those results by priority. The listing's task tools include `create_task`, `get_task`, `delete_task` and `search_tasks`.